**After a tool sends data back, can Claude stop and consider it before deciding what to do next, or is all the reasoning done at the start?**

Claude can reason at that point too. The Claude API calls this interleaved thinking: Claude thinks between tool calls and reasons about each tool result before its next step. How you get it depends on the thinking mode. Adaptive thinking (`thinking: {"type": "adaptive"}`), where Claude decides when and how much to think, interleaves automatically. Manual extended thinking, the legacy mode with `type: "enabled"` and `budget_tokens`, requires the `interleaved-thinking-2025-05-14` beta header. That header works on Claude Sonnet 4.6 (deprecated there), Claude Opus 4.5, Claude Sonnet 4.5 and Claude Haiku 4.5. Claude Opus 4.6 interleaves only in adaptive mode.